`['type' => 'adaptive']` is the value of `thinking:` that selects adaptive thinking in the Anthropic PHP SDK. In this mode, Claude itself settles, dynamically, whether a request gets extended thinking and how much of it. It is the recommended mode for Claude 4.6+ models: Fable and Mythos 5, 5.1 and 5.2, Opus 4.6 and later, and Sonnet 4.6 and later.

```php
$message = $client->messages->create(
    model: 'claude-fable-5-2',
    maxTokens: 16000,
    thinking: ['type' => 'adaptive'],
    messages: [
        ['role' => 'user', 'content' => 'Is 391 a prime number?'],
    ],
);
```